**Troubleshooting guide: `anthropic_beta_organization_webhook`**

The `anthropic_beta_organization_webhook` data source in the Anthropic Terraform provider (public beta) reads a webhook endpoint owned by an Anthropic organization. These are the checks for four common symptoms.

**The API returns a 404.** The data source needs an organization-level credential. Check whether the `org:admin` token is tied to a workspace other than the default one, since that produces a 404. The same status appears when Anthropic has not enabled the feature for the organization.

**No deliveries arrive.** Read `state`, which says whether deliveries are sent and has two possible values, "disabled" and "enabled". If it is "disabled", look at `disabled_reason`:

- A non-empty value explains why Anthropic disabled the endpoint automatically.
- An empty string means the user disabled it. The attribute is also empty whenever the endpoint is enabled.

To enable the endpoint again after the API disables it, use the API, because Terraform does not change `state`. Disabling an endpoint deliberately is also done through the API.

**An expected event is missing, or goes to an unexpected address.** `enabled_events`, a Set of String, holds the event types delivered to the endpoint. `url` holds the HTTPS URL that deliveries are sent to, and it is a String marked Sensitive.

**Deliveries arrive but cannot be verified.** Anthropic can start delivering as soon as the endpoint is created. The receiver is unable to verify those requests until the endpoint's signing secret has been regenerated and stored.